**Semantic search on an incident ID**

Semantic search, which retrieves text by similarity of meaning, can return related sections that lack a specific identifier. Claude Academy's course "Building with the Claude API" demonstrates this with a search for the incident ID "INC-2023-Q4-011" in a document. The results included the cybersecurity section, which does contain the ID. They also included a financial analysis section that never mentions the incident.